`web_tools.max_content_tokens` is a web tool setting for self-hosted Claude Managed Agents that caps how much of a fetched page the model reads. The cap is measured in tokens and applies to each page that the `web_fetch` tool retrieves. As a server-wide setting, it covers every agent once the change is applied, and adding it also turns web tools on.